The workspace limit on Claude Platform is 1,000 workspaces per organization by default. Workspaces are the units that divide an organization's API usage among projects, environments or teams. Two kinds are excluded from the count: archived workspaces and the default workspace that every organization has. An organization that needs more than 1,000 contacts its account team. Creating a workspace while at the limit returns a `400` error with the message `Workspace limit reached`.